Who issued it, whom is it for, what is it for, is it current, and is this agent permitted? A receiver (an MCP server or gateway) asks these of every JWT naming an agent in self-hosted Claude Managed Agents, alongside checking the signature and header. It accepts the request only when the issuer URL matches `iss`, its own audience matches `aud`, `token_use` reads `agent`, `exp` is still ahead, `iat` isn't in the future, and one of its access rules allows `agent_id`.